**On-demand actions and Zaps in the build-connector skill**

Anthropic's small-business plugin, in the GitHub repository anthropics/knowledge-work-plugins, includes a skill called build-connector. When its discovery stage finds no native Claude connector for an owner's tool, the skill follows the reference file `use-zapier.md`. That file covers working with the Zapier MCP server: authenticating, checking whether an app or action exists, connecting the app's account, enabling exactly the actions the scope named, testing against the owner's actual use case, and estimating the task bill.

The file distinguishes two modes. On-demand actions are the default. Zapier's MCP server exposes the tool's actions, and Claude calls them only when a skill runs. There is no schedule, no polling and no Zap in the owner's dashboard, and Zapier tasks are spent only on actual use. The skill says most scopes need this mode, giving as examples a lead pull when the morning brief runs and a record lookup when the owner asks.

A Zap is the exception. It is a standing automation on Zapier's side: an event fires and the Zap acts, around the clock, without Claude. Because it keeps running and billing on its own, the skill builds one only when something has to happen while nobody is talking to Claude. The Zap is named explicitly in the consent step, is turned on only after a test run passes, and gets a name the owner can identify six months later, such as "Claude: ServiceTrade open work orders" rather than "Zap 47."

Claude is told to state the mode out loud, since owners who hear "Zapier" picture Zaps. For an on-demand build the suggested wording is "no Zaps, nothing runs in the background, Zapier is just the pipe."